**Q: If a deployment runs on its own, where does its opening instruction live? I expected a plain prompt string somewhere.**

Look at `initial_events`. In Claude Managed Agents (a Claude API beta), a deployment binds an agent to initial events along with an environment, credentials, and an optional schedule. The `initial_events` field is an array, and it can hold a user message event, whose `type` is `user.message`. The wording of the instruction sits inside that event's `content` array as a text block:

```json
"initial_events": [
  {
    "type": "user.message",
    "content": [
      {
        "type": "text",
        "text": "Compile yesterday's orders into report.md."
      }
    ]
  }
]
```

There are two `type` keys at different levels: `user.message` labels the event, and `text` labels the content block within it.